The end-to-end evaluation in the Claude Cookbook's "Retrieval augmented generation" (RAG) guide, published July 2, 2024, uses a judge model to compare each Generated Answer with a reference Correct Answer. In the recorded run, Claude 3 Haiku generated the answers and Claude 3.5 Sonnet judged them. Each verdict sits inside `<content>` tags and holds an `<explanation>` followed by an `<is_correct>` value of `true` or `false`:

```xml
<content>
<explanation>The Generated Answer is correct. ...</explanation>
<is_correct>true</is_correct>
</content>
```